**What changes between the first and second skills request?**

*Do I need to make up a container ID for my first Agent Skills call in Go? And what differs when the user then says "Add a fourth slide"?*

The first request has no `ID`. It sets only `Skills` in `anthropic.ContainerParams`. The follow-up in the Anthropic Go SDK keeps the same `Skills` and the same `CodeExecutionTool20260521Param` tool, adds the container `ID` from the first response, and extends `Messages` with `response.ToParam()` and the new user message.

```go
next := anthropic.MessageNewParams{
    Model:     "claude-opus-5-6",
    MaxTokens: 16000,
    Container: anthropic.MessageCreateParamsContainerUnion{
        OfContainers: &anthropic.ContainerParams{Skills: skills},
    },
    Tools: []anthropic.ToolUnionParam{
        {OfCodeExecutionTool20260521: &anthropic.CodeExecutionTool20260521Param{}},
    },
    Messages: []anthropic.MessageParam{
        anthropic.NewUserMessage(anthropic.NewTextBlock("Create a 3-slide presentation on X")),
        response.ToParam(),
        anthropic.NewUserMessage(anthropic.NewTextBlock("Add a fourth slide")),
    },
}
if response.Container.ID != "" {
    next.Container.OfContainers.ID = anthropic.String(response.Container.ID)
}
```